**Q: My understanding is that the dataroom-watcher agent can send our deal team the closing status every day without someone running the command by hand. Correct?**

That matches how the integration is described. In Anthropic's claude-for-legal corporate-legal plugin, the dataroom-watcher agent works with the closing-checklist skill in three steps. It checks the checklist daily, pulls any status updates from email or Slack if those are connected, and posts the "what's blocking" report to the deal team channel. That report is the skill's Mode 4 output, the status report listing blocking items and the critical path. The email and Slack step is conditional, so those updates are pulled only when a connection exists.